Editing what a role grants is not something a Claude Enterprise automation can do through the Admin API. Role definitions come from two places: claude.ai organization settings and provisioning by Anthropic. A script can still inventory the result, listing the organization's own roles and inspecting each role's permissions. That view comes from the custom-role endpoints under `/v1/organizations/rbac_roles`, which only read and exist only for Claude Enterprise organizations.